In Anthropic's claude-for-legal repository, the vendor-ai-review skill of the ai-governance-legal plugin has Claude do two things with each core AI term in a vendor contract. Claude first extracts what the contract actually says. It then compares that language with the team's recorded position, which has three levels: standard, acceptable fallback and automatic no. Those positions are stored under the `## Vendor AI governance` heading of `~/.claude/plugins/config/claude-for-legal/ai-governance-legal/CLAUDE.md`. The skill does not supply the default positions; they come from the team's playbook.